**A session-level mode built on system messages**

A session-level mode is a setting that an application turns on for a stretch of a conversation. In the Claude Messages API, on supported models such as Claude Opus 5.6, a mid-conversation system message (`role: "system"` inside `messages`) can open the mode by granting standing consent to an expensive capability, for instance launching multiagent workflows automatically. A short refresher follows every several turns, and an exit notice is sent when the mode is turned off.